Drafts for bills, notes and refunds are covered by `create_bill_draft`, `create_credit_note_draft`, `create_debit_note_draft` and `create_customer_refund_draft`, all tools of the Taokeh connector for Claude. The same `create_` and `_draft` naming runs through its asset tools (`create_asset_draft`, `create_asset_disposal_draft`), bank tools (`create_bank_account_draft`, `create_bank_clearing_draft`) and delivery order tools (`create_delivery_order_draft`, `create_delivery_order_invoice_draft`), plus `create_contact_draft` and `create_contra_draft`. In Taokeh, accounting software for Malaysian small businesses, a draft posts only after a person approves it.